`CLAUDE_CODE_AUTOMOUNT_ROOTS`, available in Claude Code v2.1.323 or later, lists automount root folders for Claude Code to skip. It applies when Claude Code looks in the folders above the working directory for files such as `CLAUDE.md`, skills and `.mcp.json`, and it is meant for cases where those lookups wait on an automounter. Each path must be absolute and contain no symlink. Multiple paths are separated with `:` on Unix or `;` on Windows. With two example paths on Unix:

```bash
export CLAUDE_CODE_AUTOMOUNT_ROOTS="/net:/mnt/auto"
claude
```